Logging in to the database with a token, or by any method that isn't a SCRAM password, means that `channel_binding=require` has to be removed from the connection string before a self-hosted Claude Managed Agents upgrade. Left in place, it keeps the server from starting. TLS has a startup rule of the same kind, and neither rule depends on the release being replaced: a string that configures TLS through `ssl` must be rewritten to use the `sslmode` parameter.